The `products[]` parameter, passed on both `/usage` and `/cost` in Claude Platform's Usage and Cost Analytics API, trims an organization's figures, which otherwise also count Claude Code and Console use. The values for API workloads are `messages_api`, `message_batches_api` and `managed_agents_api`.

```
GET /v1/organizations/analytics/usage?products[]=messages_api&products[]=message_batches_api
GET /v1/organizations/analytics/cost?products[]=messages_api&products[]=message_batches_api
```

The filter retains only rows attributed to the named products. Rows that carry no product, and traffic attributed to another product, disappear from the result, so the filtered total has to be checked against an unfiltered read.